Some platforms that serve Claude limit how a PDF may be supplied, for instance to base64 data only. Three carry no listed limit of that kind and provide PDF support for all models in the Messages API and in Managed Agents alike. They are the Claude API, Claude Platform on AWS, and Claude Models on Google Cloud (Anthropic managed).